**Can someone show a spiffe-helper config for Idira SWA plus the Claude API? We run both Kubernetes and bare metal.**

spiffe-helper keeps a current JWT-SVID (the Secure Workload Access identity token) in a file for Workload Identity Federation. Here is `helper.conf` for Kubernetes:

```text
agent_address = "/tmp/swa-agent/public/api.sock"
cert_dir      = "/run/swa-agent/anthropic"
daemon_mode   = true

jwt_svids = [{
    jwt_audience       = "https://api.anthropic.com"
    jwt_svid_file_name = "token"
}]
```

For VMs and bare metal, one line changes, because the SWA Agent socket is elsewhere:

```text
agent_address = "/run/swa-agent/api.sock"
```

The token file is created under `cert_dir`, so both configurations produce `/run/swa-agent/anthropic/token`. The `jwt_audience` value is the same `https://api.anthropic.com` that the Claude federation rule sets as its `audience`.